Getting the most out of Wyndham Rewards points is one thing a user can ask Claude about after adding the right plugin. Free nights and discounted nights around the world are what the points can go toward, and the Wyndham Hotels and Resorts plugin in the Claude marketplace lets users explore how to spend and maximize them.